Test fixtures that create a bare request to feed into an interceptor need attention when the Claude API Java SDK is upgraded to the release for API version `2026-10-21`. A fixture like the first one below fails at `build()` with an `IllegalStateException`, because no base URL was given. Supplying one through `baseUrl` on the `HttpRequest` builder resolves the failure.

```java
// Throws IllegalStateException
HttpRequest.builder().method(HttpMethod.GET).build();

// Builds
HttpRequest.builder().method(HttpMethod.GET).baseUrl("https://api.anthropic.com").build();
```